**Decision guide: which UI5 Modernization command to run**

The UI5 Modernization plugin modernizes SAPUI5 and OpenUI5 applications, and it offers three ways in. Whichever looks right, first confirm the plugin's stated requirements: a UI5 project with `ui5.yaml` and a clean git working directory.

**Does the whole application need upgrading?**
Use the full workflow. It is a structured process of five phases that brings a UI5 app to manifest version 2.0.0, with 1.136.0 as the minimum framework version. A single command launches it end to end, through all five phases:

```
/modernize-ui5-app
```

**Is the job one particular kind of problem?**
Invoke an individual skill, which is the plugin's route for targeted fixes. Examples of skills that can be run this way are:

```
/fix-deprecated-controls
/fix-js-globals
/fix-csp-compliance
/modernize-test-starter
```

**Is the job an FLP Sandbox configuration?**
That configuration has its own command, which modernizes FLP Sandbox configurations separately:

```
/modernize-flp-sandbox
```

In short, the choice follows the scope of the work. An upgrade of the entire app to manifest version 2.0.0 points to `/modernize-ui5-app`, a narrow fix points to a single skill such as `/fix-js-globals`, and FLP Sandbox configurations point to `/modernize-flp-sandbox`.